The Claude Tag error "I couldn't find a Claude Code environment for your account" usually goes away when you mention Claude again in the Slack DM. When it keeps returning, the environment your account is set to use may no longer be available. Check it at `claude.ai/code`. A separate case goes elsewhere: if a channel, not a DM, shows session-start failures that mention an environment, report them to your Claude admin, who manages the organization's Claude account at claude.ai.